**Arguments that arrive in pieces**

Lena, a contractor setting up developer tooling for a media agency, notices that Claude Code receives mangled options from her launch script. A rule that should be one value shows up as several words, and a logged Slack link looks wrong.

The agency uses a Claude Code self-hosted environment (public beta on Team and Enterprise plans). Its runner passes arguments and variables to a wrapper script, which starts in place of the Claude Code binary, or to a `command` hook. Those values may hold JSON, full sentences, or a permission rule like `Bash(npm run test *)`, and the Slack thread link can include `?` and `&`. A shell acts on such characters, so Lena must quote every argument and variable. Arguments go on as `"$@"`, and each variable gets its own quotes:

```bash
echo "${CLAUDE_CODE_REMOTE_SLACK_THREAD_URL:-}" >> /var/log/threads.log
exec "$CLAUDE_RUNNER_CLAUDE_BIN" "$@"
```